**Is the Linux version of the Claude desktop app just a chat window, or does it do coding too?**

It does both, and it includes a third part as well. The Claude desktop app on Linux, which is in beta, gives you Chat, Cowork (the part of the app for longer agentic work), and Claude Code. Inside the desktop app, Claude Code comes with parallel sessions, visual diff review, an integrated terminal and editor, and live app preview. You can keep several coding sessions going at once, look over changes as visual diffs, use the terminal and editor without leaving the app, and preview the app you are building while you work.